Liam searched his log for a pass or a fail, got zero matches, and nearly closed the ticket as "no errors found." He is a site reliability engineer testing a runner for a Claude Code self-hosted environment (public beta, Team and Enterprise plans), which runs cloud sessions inside his network. He wanted to know whether auto mode's server-side classifier review reaches those sessions.

A runner log with no `auto mode server check` line for the session makes the test inconclusive. Four places can reveal the cause:

- **The session:** the command must have run in auto mode on Claude Code v2.1.341 or later.
- **The proxy or gateway:** it may reject model requests that ask for the review.
- **The wrapper script:** it must keep file descriptor 3 attached.
- **The runner's warnings:** `[runner:warn]` lines since the runner last started.

The line's wording can also change in any release.